A separate context window, a custom system prompt, access to specific tools, and permissions that are independent: these four properties describe an assistant built for one particular kind of work in Claude Cowork. A plugin, the installable package that extends Claude Cowork for a specific job, can carry such assistants. Anthropic's Claude Cowork product guide calls them subagents.